No installation step is needed to try Anthropic's skill for building on Claude Managed Agents, because Claude Code automatically picks up the skills in `.claude/skills/` when it is run inside the repository's folder. Three shell commands fetch the repository, enter it and open Claude Code:

```bash
git clone https://github.com/anthropics/launch-your-agent.git
cd launch-your-agent
claude
```

Typing the slash command `/launch-your-agent` at that point begins the skill of the same name, launch-your-agent.